**Teaching Claude a lawyer's voice: Skills on Anthropic's legal team**

A Skill is a file of instructions, scripts and resources that Claude loads when it is relevant to a task. Mark Pike, Associate General Counsel and a product lawyer at Anthropic, used Skills for two purposes, according to Anthropic's article "How Anthropic's legal team cut review times from days to hours with Claude" (December 8, 2025). One was workflow consistency. The other was voice and writing style.

To capture his own style, Pike gave Claude ten of his recent memos to analyze. The aim was for Claude to learn how he prefers to format a document and what he typically puts into a product legal brief. With the resulting skill in place, he could upload a product roadmap into a Claude project, invoke the skill, and receive a first draft written in his voice.

The approach extends beyond one lawyer. The article says that different skills serve different specialties, and it names four: employment, commercial, privacy and corporate. A skill can teach Claude to write like an employment lawyer, or to format memos as a product lawyer would.

Pike carried the idea forward into a vision of how legal teams might pass on what they know. In the future he pictured, new lawyers would inherit their team's accumulated knowledge through prompt libraries and skills. A new hire would not need to read through old memos to pick up the house style. That person could instead invoke a skill that teaches Claude to write like the team's product lawyer, or to format board minutes in the way the corporate group prefers.